Approved roots, in the Model Context Protocol (MCP), are the files and folders that an MCP server has been granted on the local machine. On a server that enforces them, an attempt by Claude to access a file outside those roots returns an error. Claude can then tell the user that the file isn't accessible from the current server configuration. Enforcement is the developer's responsibility, since the MCP SDK does not apply root restrictions automatically.